`sources` (`Sources` in C# and Go) appears on every channel or workspace object in the Claude Tag API, a beta for Claude Enterprise organizations. It names the level that each setting's value comes from. For all settings except instructions, the content depends on the read. A read of stored values names the channel or workspace itself, or gives `null` for an unset setting. A read of what applies, with `include_inherited` set to `true`, names the level that sets the value. If no level does, the source is:

```json
{"type": "default"}
```